# Worked example: studying a tender with the Masnet plugin

Suppose a supplier opens a conversation in Claude with the Masnet plugin, which works with Chile's public procurement, and wants to study a tender on Mercado Público. Each step below pairs a request with the skill whose description covers it.

**Before any query.** The description of masnet-primeros-pasos calls for using it ahead of the conversation's first query to Masnet. It holds the first steps of the connection and the common rules for working with Masnet from the assistant.

**"Which tenders are closing soon?"** This request belongs to masnet-licitaciones, the skill for searching, reviewing and evaluating Mercado Público tenders in Masnet. The supplier could equally ask for the tenders in a folder or under a tag.

**"What does this tender require?"** Here masnet-bases-y-kim applies. It reads what the tender documents (bases), the annexes and the forum require, and it can take the question to KIM, the Masnet document assistant whose answers come with citations.

**"What price should I bid on this line?"** Pricing goes to masnet-mercado-y-precios, which analyzes prices and the market of Chilean public procurement. The same skill handles the follow-ups of whether the supplier's price is competitive and how much is paid for the product.

**"Save this tender in a folder and remind me about it."** The request now asks for something to be done in Masnet on the supplier's behalf, which is the job of masnet-acciones-y-propuestas. Noting something, marking tenders, saving a filter and undoing an action fall under that skill as well.